# Data questions in Claude Tag

Claude Tag, which a Slack user addresses by writing `@Claude` in a message, can answer data questions inside the thread where they come up. The feature is meant for teams whose answers live in a data warehouse, meaning the database that holds their analytics tables. BigQuery and Snowflake are two examples. A question typed in Slack becomes a query, and the query becomes a chart.

## Three kinds of request

Claude Tag handles data questions in three ways:

1. It queries the warehouse and returns a chart.
2. It posts metric reports on a schedule.
3. It builds charts from the channel's own history, with nothing else connected.

## What happens after a message is sent

Every prompt is an ordinary Slack message. The user pastes it in the channel where the team discusses its metrics. Depending on the request, Claude either runs a warehouse query or reads back through the channel history. Progress updates appear in the thread under that message, and the finished result lands in the same thread.

That result has a consistent shape: a chart accompanied by a short answer. The wording of the prompt decides whether it arrives one time or repeats on a schedule.

## The warehouse connection

Charts of warehouse metrics depend on one piece of setup. The Slack channel needs a data warehouse connection, such as one to BigQuery or Snowflake, because that connection runs the queries behind each chart. The third kind of request is the exception, since its data is the conversation already in the channel.